**Claude in Amazon Bedrock from PHP**

A community theatre sells tickets through a PHP site, and its one developer has been assembling signed HTTP requests to AWS by hand so that a model can write show blurbs. The Anthropic PHP SDK replaces that code with `Anthropic\Bedrock\MantleClient`, the client for Claude in Amazon Bedrock on the `bedrock-mantle` endpoint, which can sign requests with AWS SigV4. Install it with `composer require anthropic-ai/sdk aws/aws-sdk-php`, pass the region as the named argument `awsRegion`, and call `messages->create`. The model below is Claude Opus 5.5; check its criteria under Amazon Bedrock model access in the AWS console first.

```php
use Anthropic\Bedrock\MantleClient;

$client = new MantleClient(awsRegion: 'us-east-1');

$message = $client->messages->create(
    model: 'anthropic.claude-opus-5-5',
    maxTokens: 1024,
    messages: [
        ['role' => 'user', 'content' => 'Hello, Claude'],
    ],
);

echo array_find($message->content, fn ($block) => $block->type === 'text')->text;
```